The Claude pane in PowerPoint crashed twice while Darnell, a sales manager, was polishing a pitch deck. He figures that a tally somewhere at Anthropic now shows two crashes beside his name.

A tally exists, but this one has no name on it. Claude for M365 sends Anthropic a crash metric that counts errors the add-in did not catch. The metric carries the Office app and its platform, and no identifiers. If Darnell's crashes came from uncaught errors, the metric counts them as errors in PowerPoint on his platform and says nothing about who he is.

The metric is separate from other records. A crash log record, when the add-in sends one, includes a session ID, and with a Claude account sign-in, error reports sent to Sentry carry the user's account ID. The absence of identifiers applies to the crash metric itself.